An animation studio runs its render-troubleshooting agent on its own hardware. The developer wants to give each job both an uploaded file of settings and the agent's long-term notes on past failures.

With Claude Managed Agents on a self-hosted environment, only the notes can be attached as a resource: these sessions accept `memory_store` resources and nothing else. A memory store (beta) holds text documents across sessions, and attaching one looks the same as for a cloud session. In Python:

```python
session = client.beta.sessions.create(
    agent=agent.id,
    environment_id=environment.id,
    resources=[{"type": "memory_store", "memory_store_id": store.id}],
)
```

Access defaults to `read_write`. The environment worker downloads the store into the sandbox and keeps that copy in sync.

Check the platform first. On Claude Platform on AWS and on Claude Models on Google Cloud (Anthropic managed), sessions on self-hosted environments can't use memory stores.